**`setMode` with `bypassPermissions` in Claude Code hooks**

A `setMode` permission update entry with the mode `bypassPermissions`, returned by a Claude Code `PermissionRequest` hook, takes effect only if the session was launched with bypass mode already available. That requires `--dangerously-skip-permissions`, `--permission-mode bypassPermissions`, `--allow-dangerously-skip-permissions`, or `permissions.defaultMode: "bypassPermissions"` in user, `--settings`, or managed settings. Otherwise the update is a no-op. It is also a no-op when `permissions.disableBypassPermissionsMode` disables the mode or the session starts in restricted mode. Whatever the `destination`, `bypassPermissions` is never persisted as `defaultMode`.